**Targeting one model, several, or a pattern**

Suppose a Claude Code hook should run before a switch to either of two models. Joining the names with a pipe, as in `claude-opus-4-6|claude-opus-5`, does that. For a broader group, a regular expression like `.*opus.*` works, and for a single model its exact name is enough. These are the three accepted forms for the `matcher` of a PreModelSwitch hook, an event that requires v2.1.251 or later.